It is noon, and a data engineer is about to leave for a long lunch and two meetings. Her Claude Code conversation about a pipeline migration has grown long, and she plans to shorten it. Should she do so now or when she gets back?

Now is cheaper. The `/compact` command replaces the conversation with a shorter one, a summary. Afterward nothing in the conversation matches the prompt cache, the server's saved state for the unchanged beginning of a request, although the system prompt in front of the conversation survives.

Writing the summary itself is cheap as long as the old conversation is still cached. The cache expires with time, so Lydia Hallie's article "Maximizing the value of your Claude Code sessions" says compacting is a lot cheaper before a long break than after one. She runs `/compact` and then leaves her desk.